**`plugins().versions().download` in the Anthropic Rust SDK**

`client.organization().plugins().versions().download(VersionDownloadParams)` is the Anthropic Rust SDK method that downloads the content of one version of an organization plugin. It sends `GET /v1/organizations/plugins/{plugin_id}/versions/{version}/content`, so the path names both the plugin and the version. Awaiting the call returns a `ByteStream`, not a `PluginVersion`.

```rust
// params: VersionDownloadParams
client.organization().plugins().versions().download(params).await
```